**Three Box hostnames to allow for Claude Desktop devices**

A network team preparing devices for Claude Desktop on third-party inference should allow outbound HTTPS to `api.box.com`, `account.box.com`, and `mcp.box.com` if users will work with Box content. The host `mcp.box.com` is where Box's remote MCP server runs, and `https://api.box.com` is the authorization server named in the configuration. All three hosts are needed by the Box connector.